**Looking up a single compliance review item in Python**

When a program holds the ID of a compliance review item and needs the item itself, the Anthropic Python SDK gets it from GET /v1/compliance/review/items/{item_id}. The response is typed as `BetaComplianceReviewItem`. Fetching by ID is the only operation that the beta `items` resource provides; it cannot list, create, update or delete items. The method for the lookup is `retrieve`, found at `client.beta.compliance.review.items`.

```python
review_item = client.beta.compliance.review.items.retrieve(item_id)
```